**Confirmation before a connector changes a record**

Before a connector alters anything in a business's system of record, the owner should see exactly what the change is and approve it. One such prompt says that work order WO-4471 would be marked complete with its close date set to today, then asks "Confirm?" An owner's request for write access does not remove this step, since the requirement applies to every write whatever was asked for. Anthropic's Small Business plugin sets the rule in its build-connector skill, which describes it as not a preference.